**I'm confused about who does what. For a custom `lookup_order` tool on the Claude API, which steps fall to my application?**

A tool you define yourself is a user-defined tool, and running it is your application's responsibility. When Claude decides to use `lookup_order`, the response contains a `tool_use` block holding the input Claude chose. From there you have three steps:

1. Run your `lookup_order` logic with that input.
2. Send the output back to Claude in a `tool_result` message.
3. Continue the conversation.

Server-side tools work differently. With code execution, for example, the work happens on Anthropic's infrastructure, and your application executes nothing client-side. You include the tool definition, and Claude handles the rest.